**Q: I've run plenty of sell-side auctions. Apart from the contract markup and financing, what does the process-letter skill put in a second round letter?**

A: Besides remaining diligence items and exclusivity terms, the process-letter skill in Anthropic's Investment Banking plugin (anthropics/financial-services) calls for four further items in a final bid or second round letter. Regulatory analysis addresses antitrust filing requirements and timeline. Key personnel terms cover employment agreements, compensation and rollover equity. A binding versus non-binding item clarifies what is binding at this stage. Finally, the evaluation criteria explain how bids will be evaluated, and the skill names four: price, certainty, speed and fit.